Picture a Claude API agent with 500 tool definitions attached, or with a GitHub MCP server's whole toolset. Anthropic cut cost by 45% in the first case and by 20% in the second, where the toolset was deferred, with neutral latency and no quality cost for tools a task never needs. The lever was tool search, and accuracy with it fell in the same range as accuracy without. Removing unneeded tokens more generally, known as input trimming, lowered a small triage agent's bill by another 21% to 26%.